**An older snapshot is missing from the history**

If a change made to an agent's memory six weeks ago no longer appears among the stored snapshots, age is a possible reason. Claude Managed Agents memory stores (beta) guarantee each snapshot for 30 days after it's written, and past that point it might be removed. Only the recent snapshots of a memory that still exists are protected whatever their age. To hold on to anything else, export it through the API while it is still retained. These snapshots are the store's memory versions, with IDs of the form `memver_...`.